**How many workflow agents can one self-hosted Managed Agents server run in parallel?**

Up to 128, as long as `scheduler.max_concurrent_turns` is at its default. On self-hosted Claude Managed Agents, dynamic workflows (in beta) let an agent write a script that starts many agents and combines their results, and the server runs that script in the background as a workflow run. The figure of 128 counts the workflow agents that one server has working at the same moment.

Don't confuse it with the size of a run. By default, a single run can start 1,000 agents, a number that `workflows.max_agents_per_run` controls. The 128 is a per-server concurrency figure, and it holds for the default value of `scheduler.max_concurrent_turns`.